**Briefing: importing an existing organization webhook into Terraform**

**What is being imported.** An organization webhook endpoint is an HTTPS URL that gets one signed request for each event it subscribes to. It belongs to the organization rather than to a workspace. The Anthropic Terraform provider, whose only official address is `anthropics/anthropic`, models it as the `anthropic_beta_organization_webhook` resource. The provider is in public beta, and Anthropic notes that breaking changes may require configuration updates.

**How the import works.** An endpoint that already exists is imported by its ID. The `terraform import` command takes the resource address first and the webhook endpoint ID second:

```shell
terraform import anthropic_beta_organization_webhook.example_beta_organization_webhook '<webhook_endpoint_id>'
```

Here `<webhook_endpoint_id>` is a placeholder for the real ID, and `example_beta_organization_webhook` is the resource name used in the provider's example.

**What the resource reports.** Five attributes are read-only:

- `id` is the ID of the webhook endpoint.
- `created_at` is the time the endpoint was created.
- `updated_at` is the time it was last changed.
- `state` says whether deliveries are sent to the endpoint.
- `disabled_reason` says why Anthropic disabled the endpoint automatically, and it is an empty string when the endpoint is enabled or a user disabled it.

All five are strings, and the two timestamps use RFC 3339 format. The endpoint's signing secret is not among the attributes, and Terraform does not store it.